A systems administrator has rolled out a `managed-mcp.json` file, which holds her organization's deployed MCP servers, for Claude Code. Two requests follow. An analyst wants the connectors from claude.ai available in his sessions, and a front-end developer wants Claude Code's browser integration running too.

Each request has its own Claude Code setting. `allowAllClaudeAiMcps` loads the claude.ai connectors that Claude Code fetches itself alongside a deployed `managed-mcp.json`. `allowClaudeInChromeWithManagedMcp` lets the built-in Claude in Chrome server run alongside that same file.

Both keys have the scope `Managed`, so they go only in the settings the organization deploys. The analyst and the developer cannot place them in `~/.claude/settings.json` or a project file. The administrator adds either key, or both, to the managed settings.